**Q: Which subagents does review-pr in claude-code-action call on?**

Five are named. The `review-pr` command in the GitHub repository anthropics/claude-code-action tells Claude to carry out a comprehensive code review of a pull request using subagents for key areas, and its file, `.claude/commands/review-pr.md`, lists them in this order:

```
- code-quality-reviewer
- performance-reviewer
- test-coverage-reviewer
- documentation-accuracy-reviewer
- security-code-reviewer
```

Going by their names, the areas covered are code quality, performance, test coverage, accuracy of documentation and security. Note that the last one is spelled `security-code-reviewer`, with "code" in the middle.